Log files for a food-truck ordering assistant are dotted with one-word fragments that no customer ever saw. They come from a timer that asks Claude for the shortest possible reply and throws it away, purely to get the long menu instructions loaded ahead of the lunch crowd.

This workaround warms the Claude prompt cache with `max_tokens: 1`. The Claude API supports cache pre-warming with `max_tokens: 0`, which is preferred where the request allows it. No output is produced, so there is no single-token reply to discard, no output tokens are billed, and the purpose of the request is unambiguous.

The zero value is rejected with `stream: true`, `thinking.type: "enabled"`, `output_config.format`, or a `tool_choice` of `{"type": "tool", ...}` or `{"type": "any"}`, and also inside a Message Batches request.